Re-authorizing a claude.ai connector sometimes changes nothing in Claude Code, because the rejected credential is the token from the Claude Code login and not the connector's authorization. Connectors are MCP servers added in claude.ai. Clearing the problem takes two steps in order: run `/login` to sign in once more, then open `/mcp` and reconnect the connector. You can recognize this case by the label `session token rejected` in `/mcp`, or by `claude.ai rejected the session token` in the detail view.